**Merge semantics in the Claude Admin API's Update Project Tags endpoint**

A project tag pairs one of an organization's tag keys with a value on a particular Claude project. The Admin API changes these tags through a single write endpoint, Update Project Tags:

`POST /v1/organizations/apps/projects/{claude_project_id}/tags`

The Admin API for project tags is in beta for eligible Claude Enterprise organizations, and not every project can have tags.

The endpoint merges rather than replaces. The request body holds one parameter, `tags`, which is a map of changes with at most 64 tag keys. Each entry is read as an instruction:

- A string of 1 to 256 characters sets the tag key's value, or replaces the value that is already there.
- `null` removes the tag key's value from the project.
- A tag key that the map doesn't name keeps its current value.
- An empty map, `{}`, changes nothing.

Because of the last two rules, leaving a key out never clears it. Removal always takes an explicit `null`.

Changes to the project that the request names are applied as a unit: all of them take effect, or none do. A request with five entries can't leave the project with three updated and two untouched.

A project can hold values for at most 16 tag keys, and archived keys count toward that number. The limit is checked against the result of the merge, not against each step. A project that already has 16 values can therefore drop one tag and gain another in the same request, since it ends at 16 again. The two numbers measure different things: 64 caps the tag keys named in one request, while 16 caps the tag keys with values on one project.